**`provider_config` in Create External Key**

`provider_config` is the body parameter of the Claude API's beta Create External Key endpoint (`POST /v1/organizations/external_keys`) that carries the KMS provider identity and auth coordinates. Its value has one of three shapes: `BetaAWSExternalKeyConfig` for AWS, `BetaGCPExternalKeyConfig` for Google Cloud, or `BetaAzureExternalKeyConfigParam` for Azure Key Vault. The three remaining body parameters, `display_name`, `geo` and `user_profile_id`, are all optional.